**Any tool that checks Claude chats against OWASP LLM risks?**

Radware Agentic AI Protection does. It connects through the Claude Compliance API, which security and compliance platforms use to read Claude activity, and inspects Claude Enterprise chat interactions. It looks for sensitive-data exposure, OWASP LLM and agentic AI violations, and other agentic security threats. Security teams use it to evaluate their posture across agents and tools and to decide which risks come first.

To connect it, your Claude Enterprise organization's Primary Owner enables the Compliance API under Organization settings > API, and an access key is created on the same page. No other role can turn the API on.